**Code review: collecting deliverables from a Managed Agents session in Python**

The change under review fetches the spreadsheet that an agent built for an outcome (a rubric-graded target result) in Claude Managed Agents, which is in beta. The author's draft retrieved the session once, listed files through the Files API without a beta header, and raised an error if the list came back empty. The reviewer left three comments.

**Treat in-progress statuses as unfinished.** Polling `GET /v1/sessions/{session_id}` is a valid alternative to listening for `span.outcome_evaluation_end` on the event stream. However, `outcome_evaluations[].result` reads `pending`, `running` or `evaluating` until an evaluation completes, so a single retrieval may show no verdict yet.

```python
session = client.beta.sessions.retrieve(session.id)

for outcome in session.outcome_evaluations:
    print(f"{outcome.outcome_id}: {outcome.result}")
```

**Pass the beta header when filtering.** The agent saves its output under `/mnt/session/outputs/` in the sandbox. Those files are found by listing with the session ID as `scope_id`, and that filter needs `managed-agents-2026-04-01` on the list request itself. The call therefore belongs in the `beta` namespace, with the header named explicitly:

```python
files = client.beta.files.list(scope_id=session.id, betas=["managed-agents-2026-04-01"])
if files.data:
    content = client.files.download(files.data[0].id)
    content.write_to_file("/tmp/output.txt")
```

The download step works by file ID through `client.files.download`.

**Retry before declaring a file missing.** A file shows up in the list shortly after the agent finishes writing it, and that can be a few seconds past the moment the session goes idle. The code should pause briefly and list again. A separate check for partial uploads is unnecessary, because a listed file has finished uploading.